# Comparison: batch spans and tool runner spans

A Message Batches API request and a run of the Anthropic SDK's Messages tool runner leave different OpenTelemetry spans, so a dashboard needs a separate query for each.

**Who emits them.** `anthropic.messages.batches.<method>` comes from both the SDK and the Claude API. Its kind and parent match those of `anthropic.messages.create`. The API span for the request is the child of the SDK span and has no children of its own. `anthropic.messages.tool_runner` comes from the SDK and covers the runner's loop of requests and tool uses.

**What a batch span says.** `anthropic.message.batch.id` identifies the batch that the method acts on. On `create` it is the ID of the new batch, and it is missing on `list` and on a `create` that failed. `anthropic.message.batch.request_count` is an `int` found only on `create`, and it counts the items in the `requests` array. A batch submitted with 200 items shows `200`.

**What a runner span says.** Filter on `gen_ai.operation.name`, which is `invoke_agent`. The value of `gen_ai.request.model` is the model of the loop's first request. `gen_ai.output.type` is `json` when the requests set the output format to JSON, and the attribute is absent otherwise.

**Choosing a query.** To chart submitted batch sizes, read `anthropic.message.batch.request_count` on `anthropic.messages.batches.create`. To chart tokens per runner loop, read the `anthropic.messages.create` children, because the `anthropic.messages.tool_runner` span carries no usage attributes.